**Calculation walkthrough: a month of Claude in Microsoft Foundry on an Azure bill**

An Azure bill for Claude in Microsoft Foundry does not list a price per million tokens (MTok). It carries a single line item counted in Claude Consumption Units (CCUs). A CCU is a unit of measure that exists solely for invoicing on Marketplace Platforms such as Claude in Microsoft Foundry and Claude Platform on AWS. Its price is fixed at $0.01 USD, which means that 100 CCU stand for $1.00 USD of fees after discounts.

Suppose a month's traffic is 30 million input tokens and 9 million output tokens on a model whose standard prices are $2 / MTok for input and $10 / MTok for output.

1. Anthropic rates the usage in USD at the standard per-model, per-feature rates: 30 × $2 = $60 for input and 9 × $10 = $90 for output, $150 in total.
2. Any negotiated discount comes off next. With a hypothetical 12 percent discount, $150 becomes $132.
3. The result is converted at $0.01 USD per CCU: $132 ÷ $0.01 = 13,200 CCU. Without the discount the count would be 15,000 CCU.

The discount therefore appears as 1,800 fewer units, and each unit still costs one cent.

In practice the 13,200 CCU accumulate over the month, because Anthropic reports the CCU quantity to the Azure Marketplace hourly. The invoice comes monthly and is paid in arrears; prepaid credits are not available on this platform. The metered amount is pre-tax, and Azure Marketplace handles tax.